**Q: Flipped `inference.api` to `messages` on our self-hosted Claude Managed Agents server, and the model IDs sent to Bedrock lost their leading `us.`. Why?**

The default prefix follows the API. On the `bedrock` provider, the server places the text in `inference.model_id_prefix` (`CMA_INFERENCE__MODEL_ID_PREFIX`) before each model ID. That text is `us.anthropic.` by default. When `inference.api` is `messages`, which selects the Claude in Amazon Bedrock (`bedrock-mantle`) endpoint, the default becomes `anthropic.` instead.

So the change that you noticed is expected when you haven't set a prefix yourself. To have other text in front of every model ID, set `inference.model_id_prefix` in the settings file. When a particular model needs one exact ID, map it in the file-only `inference.model_id_overrides`. The prefix setting applies to `bedrock` only.